**New to this: can an agent using Contentful MCP set up environments, add locales, or make tags?**

Tools for all three appear in the Contentful MCP plugin's listing in the Claude marketplace. Environments are covered by `create_environment` and `delete_environment`. Locales have a matching pair, `create_locale` and `delete_locale`. For tags, the listed tools include `create_tag`. An agent's access to them is decided in the Contentful Remote MCP App, where space admins choose which tools AI clients get, either restricting them to read-only content queries or enabling write operations.